Claude's running sessions in Slack can end when a guest policy changes; that policy sets what Claude does with a Slack guest present. Claude can also come on when a stored `false` is cleared, or start answering with a guest in the channel when a `restrict` policy is cleared. Any of these can arrive through a version-control sync, so look for them before syncing with the beta Claude Tag API for Claude Enterprise organizations.